Anthropic's /kb-article skill, found in the customer-support plugin of the knowledge-work-plugins repository, tells Claude to avoid circular links between knowledge base articles. The rule is that if article A links to article B, then B shouldn't link back to A. It comes with one exception: a link back is acceptable when both articles are genuinely useful entry points.